**We operate under zero data retention. Do I have to cut cross-session notes from my Claude agent design, or can the memory tool stay?**

It can stay. The Claude memory tool, which gives Claude a directory of files to write to and read back in later conversations, is eligible for zero data retention (ZDR). The tool runs client-side: Claude asks for a file operation, and your application carries it out against storage you control.

One condition needs checking before you commit. ZDR eligibility for the memory tool comes with restrictions for Covered Models, so find out whether the model your agent calls falls into that group. The eligibility applies to `/v1/messages` requests that include the `memory` tool.